A warehouse dashboard answers questions by pasting a full shipping handbook and a large inventory spreadsheet into each Claude API prompt. Answers take a while to start, since every uncached input token adds to time to first token. Making access efficient addresses both attachments.

For the handbook, the developer can define a tool that returns only the page or the fields a question needs, which keeps the rest of the document out of the context. For the spreadsheet, which is tabular data, code execution lets the model query the file in a sandbox, so the rows need not be pasted inline. Both approaches can add a call, and the model may spend turns fetching material it previously had in front of it. The developer should time real stock questions and keep whichever approach the eval supports.